To let Claude execute commands locally on Ubuntu or Debian, check three items: that hardware virtualization (KVM) is turned on, that your user belongs to the KVM group, and that QEMU and the packages supporting it are installed. Together they form the virtualization setup for Claude Cowork (Pro, Max, Ultra, Team and Enterprise plans) and Unified Claude in the Linux beta of Claude Desktop. Cloud tasks under unified Claude don't depend on this setup.